`/plugin configure <plugin-name>` is a command you run inside a Claude Code session to open the dialog for a plugin's `userConfig` options, its user configuration. The plugin has to be loaded first. The command matters in two situations where the dialog doesn't open by itself: when the plugin was loaded for one session with the `--plugin-dir` flag, and when it was installed from the shell with `claude plugin install`. For a plugin named `my-plugin`:

```text
/plugin configure my-plugin
```